**`InformationBarriersList` and `InformationBarriersCreate`**

`InformationBarriersList` and `InformationBarriersCreate` are two operation IDs in the Information Barriers tag of the Zoom Accounts API. The first lists Information Barrier policies through a `GET`, and the second creates a policy through a `POST` on the same collection path:

```http
GET /information_barriers/policies
POST /information_barriers/policies
```

Both are documented in `accounts.md`, the Accounts reference of the Zoom plugin's rest-api skill in Anthropic's knowledge-work-plugins repository.